**Removing a Plugin and all of its versions for good**

A pipeline that finds a Plugin it does not recognize should not treat that alone as grounds for deletion, Anthropic's documentation cautions, because an administrator or a member may have added the Plugin through claude.ai. Deletion through the Claude API is permanent and takes every stored version with it, just as an administrator's deletion in claude.ai does. Ownership can lie with the organization or with a member, including a former one. The call is `DELETE /v1/organizations/plugins/{plugin_id}`, known as Delete Plugin.